CCUs, short for Claude Consumption Units, denominate what a customer uses on Claude in Microsoft Foundry, but they do not work like prepaid credits. Nobody holds a CCU balance, and no commitment to a quantity of CCUs exists. The units describe usage as it happens: they are metered hourly and then invoiced monthly in arrears through the Azure Marketplace on the customer's Azure bill.